**Code review: a Node.js status line for Claude Code that reports prompt cache misses**

Claude Code runs a status line script with session JSON on stdin and shows its printed output at the bottom of the interface. The submitted script displays `prompt_cache.last_miss_cause`, Claude Code's likely explanation for the latest cache miss. This is the revised version:

```javascript
#!/usr/bin/env node
let input = '';
process.stdin.on('data', chunk => input += chunk);
process.stdin.on('end', () => {
    const data = JSON.parse(input);
    const pct = Math.floor(data.context_window?.used_percentage || 0);
    const miss = data.prompt_cache?.last_miss_cause;
    const YELLOW = '\x1b[33m', RESET = '\x1b[0m';

    let note = '';
    if (miss) {
        note = ` ${YELLOW}${miss.causes.join(',')}${RESET}`;
        if (miss.causes.includes('system_prompt_changed')) {
            note += ` (${miss.system_char_delta} chars)`;
        }
    }
    console.log(`[${data.model.display_name}] ${pct}%${note}`);
});
```

**Stdin.** The first draft parsed JSON before input had finished arriving. Node.js reads stdin asynchronously, so the `data` handler now accumulates chunks and `JSON.parse(input)` runs in the `end` handler.

**Null fields.** Optional chaining, as in `data.context_window?.used_percentage || 0`, handles null fields safely. The same operator guards `prompt_cache`, and `if (miss)` covers a `null` diagnosis.

**Causes.** The draft compared `causes` to one string. It is an array of one or more names, among them `tools_changed`, `system_prompt_changed`, `ttl_expired_5m` and `likely_server_side`, so `join` and `includes` are the right tools.

**Units.** `system_char_delta` arrives with `system_prompt_changed` and measures how much the system prompt's length changed in characters. The draft labeled it as tokens, which is corrected.

**Color.** ANSI escape codes are written with `\x1b` here: `\x1b[33m` for yellow, `\x1b[32m` for green if needed, and `\x1b[0m` to return to the default.

**Version.** Teammates need Claude Code v2.1.260 or later to receive `last_miss_cause`.